Transformation is on by default when the Claude TypeScript SDK wraps a plain JSON schema for structured outputs (Claude responses that conform to a supplied schema). A developer who has prepared a schema by hand and wants the API to receive precisely that version has to opt out. The opt-out is a second argument, `{ transform: false }`, given to `jsonSchemaOutputFormat()`.

```typescript
import { jsonSchemaOutputFormat } from "@anthropic-ai/sdk/helpers/json-schema";

const transformed = jsonSchemaOutputFormat(schema);
const unchanged = jsonSchemaOutputFormat(schema, { transform: false });
```

Either value can go in `output_config.format` of a `client.messages.parse()` call.